Grouping by `tags.claude_apps[<key>]` splits usage and cost by the value of a chat and session tag in Claude Platform's Usage and Cost Analytics API (beta header `analytics-usage-cost-2026-08-24`). Some rows of that report have a `null` value, and this stays true when the tag is required. Those rows hold, among other things, usage in any chat or session that had no value for the tag. Every incognito chat belongs to that group.